`04-protocol-operations.md` is the Step 4 file of the clinical-trial-protocol skill in Anthropic's life-sciences GitHub repository, a skill that generates clinical trial protocols for medical devices or drugs. Among its instructions, the file has Claude write four parts of protocol Section 10 and gives a target length for each: 10.10 Protocol Deviations at about 30 lines, 10.11 Publication and Data Sharing Policy at 40 lines, 10.12 Conflict of Interest Policy at 30 lines, and 10.13 Additional Considerations at 20-40 lines.